**The downtime record contract (claude-for-manufacturing)**

`downtime-record.md` is a handoff contract in the claude-for-manufacturing plugin, kept in the GitHub repository anthropics/claude-plugins-official under `plugins/claude-for-manufacturing/shared/contracts/`. A handoff contract defines the shape that one skill emits and another consumes. This one, at contract version 3, describes the record that the `breakdown-diagnosis` skill emits and that the `daily-production-report` skill consumes into its downtime log and exceptions. It belongs to Chain 4, which is named "breakdown to next report".